**Tag-and-stop-sequence techniques for JSON**

The tag-and-stop-sequence techniques are two prompting methods for getting JSON out of Claude. Tags means instructing Claude to put JSON inside named XML tags so it is easy to collect afterward, and a stop sequence gets rid of text that would follow the JSON. Both work on every Claude model. Assistant-message prefill, in which the request ends with an assistant message, differs: it is accepted only by the legacy Claude Haiku 4.5, and current models return a 400 for it.